**Why you might see only one Allow option**

Before using your personal connectors in a channel, Claude Tag shows a prompt whose choices are Allow, Allow with review, and Don't allow. If either Allow or Allow with review is absent, your organization may have taken it out. Removing one of that pair is possible on the Enterprise plan, and the role that can do it is an Owner of the Claude organization.